**How to check that automation fits before scripting Bundle repository grants**

Before building a pipeline that grants GitHub repositories to Claude in Slack, run through these steps. The object being automated is a Claude Tag Bundle, which holds a write access list and a read-only list of repositories and applies wherever the Bundle is attached.

**Step 1: Confirm eligibility.** The Claude Tag API is a beta for Claude Enterprise organizations only. Its Bundle repositories endpoints do two jobs: getting a Bundle's repositories and updating them.

**Step 2: Prove that reads work.** Put an Enterprise Admin API key with `read:claude_tag` in `ANTHROPIC_API_KEY`, then pass the Bundle's `capp_` ID. In Python:

```python
client = anthropic.Anthropic()

result = client.beta.organization.claude_tag.bundles.repositories.retrieve(
    "capp_011CZkZjLP1cWxj5EtMmdgbq"
)

for repository in result.repositories:
    print(repository)
```

One request returns both `repositories` and `read_only_repositories`. Updates need `write:claude_tag`.

**Step 3: Find out whether your organization may add repositories.** Organizations with restricted changes can't, and that group includes organizations that store data outside the US. The limit reaches further than it first appears. An `owner/*` entry such as `acme-labs/*` covers every repository that Claude's GitHub App reaches in that GitHub organization, and swapping it for individually named repositories counts as adding them.

**Step 4: Sort the Bundles.** The API can't change some of them. Leave those out of the pipeline and make their edits in claude.ai, the only place where they change.

**Step 5: Check GitHub.** Each repository that you plan to add must sit in a connected GitHub organization, where the GitHub App reaches it.